Support staff at a gardening Q&A site get tickets saying "the assistant wouldn't answer me", and they have no way to see why. The developer considered making a second Claude call just to classify what went wrong.

No second call is needed. When a Claude API response has `stop_reason` set to `refusal`, Claude declined for safety reasons, and the response includes a `stop_details` object describing the refusal in structured form. It has two fields worth logging: `category` and `explanation`. In the TypeScript SDK, guard the read by checking both the stop reason and the presence of the object:

```typescript
if (response.stop_reason === "refusal" && response.stop_details) {
  console.log(`Category: ${response.stop_details.category}`);
  console.log(`Explanation: ${response.stop_details.explanation}`);
}
```

Storing both values with the conversation gives support staff something to look up. The log format should allow for an empty category, since `category` can be null.